Deciding whether a marketing task should go to Claude Cowork or to chat is a question that Austin Lau of Anthropic's growth team addresses in an on-demand session. After sharing how he makes that choice, he demonstrates three of his weekly Cowork workflows: a live reporting dashboard, a morning briefing, and an audit of Google Ads search terms. Anthropic's title for the session, which also features Emily Holman of product marketing, is "How Anthropic's marketing team uses Claude Cowork".